Incremental transcript updates from a browser microphone are possible with Zoom's file-based transcription by recording short audio chunks, uploading each one through an async wrapper around fast mode (the synchronous single-file call), polling until it completes, and appending the resulting transcripts in order. The Zoom plugin's `scribe` skill for Claude considers this a practical UI pattern but only a fallback demo pattern: it is not the preferred production architecture and does not replace `rtms`, which handles live media. The technique is called pseudo-streaming, and it runs on Zoom AI Services Scribe.